# Decision Guide: How Brand Voice Handles Each Kind of Input

The guideline-generation skill in Tribe AI's Brand Voice plugin for Claude Cowork turns brand materials into voice guidelines. It accepts four kinds of input in any combination, and its instructions to Claude depend on what the user has supplied.

**Is there a discovery report?** This is the structured output of the plugin's discover-brand skill. When one is provided, Claude is told to treat it as the primary input, because its sources have already been triaged and ranked. Claude extracts those sources, along with the conflicts and gaps the report records, and adds further analysis as needed.

**Are there brand documents?** PDF, PPTX, DOCX, MD and TXT files are accepted, whether uploaded or drawn from connected platforms. They are delegated to the document-analysis agent for heavy parsing, which pulls out voice attributes, messaging themes, terminology, tone guidance and examples.

**Are there conversation transcripts?** These can come from Gong, Granola, manual uploads or Notion meeting notes. They go to the conversation-analysis agent for pattern recognition, which extracts implicit voice attributes, successful language patterns, tone by context and anti-patterns.

**Has the user described the brand?** Direct statements about brand voice and values count as an input too.

**Is nothing available?** The skill gives Claude three actions. It checks whether an earlier `/brand-voice:discover-brand` run left a discovery report, it looks in `.claude/brand-voice.local.md` for known locations of brand material, and it suggests running discovery first:

```
/brand-voice:discover-brand
```